**Q: I want one plugin set to `required` for everyone via the Anthropic Python SDK. If we change our minds, can it go back to whatever its marketplace says?**

Yes. With the Claude Enterprise Plugins API, pass `"organization"` as the target:

```python
client = anthropic.Anthropic()

setting = client.organization.plugins.installation_settings.update(
    "organization",
    plugin_id="plugin_01Hq3vX8kZcN2mB7pR4tY9wL",
    installation_preference="required",
)

print(f"plugin_id: {setting.plugin_id}")
print(f"installation_preference: {setting.installation_preference}")
```

The returned setting carries `plugin_id` and `installation_preference`. Once this organization-wide value exists, the plugin stops inheriting its marketplace's default installation setting. That break is reversible: remove the organization-wide setting later and the plugin returns to the marketplace default. The call needs an Enterprise Admin API key with `write:plugins`.